# Questions and answers: `anthropic_beta_claude_tag_bundle_target`

**What does this data source represent?**
In Anthropic's Terraform provider, `anthropics/anthropic` (public beta), it stands for a Bundle Target: one Bundle attached to either one Slack channel or one Slack workspace. The documentation adds, "More types of target can be added."

**Which attributes can a configuration read from it?**
There are five, all read-only Strings: `id`, `type`, `created_at`, `slack_channel_id` and `slack_workspace_id`. The time at which the Bundle was attached is in `created_at`.

**What values can `type` take?**
Two are available, "slack_channel" and "slack_workspace".

**Is `slack_channel_id` the same as Slack's `channel_id`?**
No. It holds the channel object's `id`, which starts with `slch_`, for the Slack channel that the Bundle is attached to.

**How is a workspace identified?**
Through `slack_workspace_id`. Its value starts with `slws_` and points to the Slack workspace that the Bundle is attached to.

**Must `experimental-claude-tag-2026-10-21` be listed in `betas`?**
No, because the data source always sends it in the `anthropic-beta` header. The `betas` argument is a List of String and the data source's one optional argument. Any values placed in it are sent in addition to `experimental-claude-tag-2026-10-21` and to the `betas` set on the provider.